The reg-feed-watcher skill in Anthropic's claude-for-legal regulatory-legal plugin has a source catalog noting that some important regulatory sources publish no feed or have retired their RSS. It gives three ways to monitor them. The first is web-page change detection, which is not currently built in. The second is email newsletter forwarding, which requires a Gmail/Outlook MCP integration. The third is manual checking through the reg-feed-watcher "manual entry" path.